Developers who already capture raw video with the Zoom Meeting SDK for Windows can reuse that design for shared screens. Both kinds of capture rely on a renderer object, `IZoomSDKRenderer`, paired with a callback class the developer writes, derived from `IZoomSDKRendererDelegate`. What differs, according to the screen share example in the partner-built Zoom plugin for Claude, is the type named at subscription. Video capture subscribes to `RAW_DATA_TYPE_VIDEO`, while screen share capture subscribes to `RAW_DATA_TYPE_SHARE`.